**`requiredMaximumVersion` and `DISABLE_UPDATES` in a Claude Code gateway deployment**

`requiredMaximumVersion` pins an organization's developers to a tested version of Claude Code. `DISABLE_UPDATES` serves the same purpose for organizations that distribute Claude Code through their own channel. Both matter in deployments that use an LLM gateway, the organization's service for forwarding Claude Code requests to a model provider, because some behavior is built into the installed version and can change with a new release. With a pin in place, the administrator controls when such a change reaches developers.